Typos in a configuration file have twice taken down a ferry operator's timetable chatbot, once from a dot where a hyphen belonged and once from a missing date suffix. The developer adds a startup check that compares the configured name against an allowlist.

The list should hold the exact IDs that the Claude Messages API supports for its `model` field. Only two of them end in a date. As a Python set:

```python
SUPPORTED_MODELS = {
    # Opus
    "claude-opus-5-6", "claude-opus-5-5", "claude-opus-5",
    "claude-opus-4-8", "claude-opus-4-7", "claude-opus-4-6",
    "claude-opus-4-5-20251101",
    # Sonnet
    "claude-sonnet-5-6", "claude-sonnet-5-5", "claude-sonnet-5",
    "claude-sonnet-4-6",
    # Haiku
    "claude-haiku-5-5", "claude-haiku-4-5-20251001",
    # Fable
    "claude-fable-5-2", "claude-fable-5-1", "claude-fable-5",
    # Mythos
    "claude-mythos-5-2", "claude-mythos-5-1", "claude-mythos-5",
    "claude-mythos-preview",
}
```

That makes twenty IDs: seven Opus, four Sonnet, two Haiku, three Fable and four Mythos. Claude Opus 4.5 (`claude-opus-4-5-20251101`) deserves a warning in the check, since it is deprecated on Anthropic-operated platforms, and all requests to a model fail once it is retired.